**Artifact publishing and network shares in Claude Code**

Artifact publishing in Claude Code was changed in version 2.1.284 (September 28, 2026) to refuse files stored on a network share. Two kinds of location were named: a `\\host\share` path and a `/net` automount. There was one exception: a file on a mapped network drive could still be published if that drive had been added with the `--add-dir` flag.